**Q: Fastest way to start a new Pixeltable project with the Claude plugin?**

Type the `/scaffold` slash command:

```
/scaffold
```

This command belongs to the Pixeltable plugin in the Claude marketplace, which helps build multimodal AI applications on Pixeltable's declarative table framework. It generates a new Pixeltable project from a template. The templates named in the plugin's listing are knowledge bases, chat agents, audio transcription, and video search, and the listing adds "and more", so those four are not the complete set. `/scaffold` is one of the plugin's two slash commands. The other, `/add-provider`, is for integrating an AI provider such as OpenAI or Anthropic into your pipeline.